**Q: How do I tell from Python that Claude really launched a workflow instead of working turn by turn? Bonus if I can grab the code it generated.**

A: Watch for the call to the Workflow tool, which Claude uses to launch a Claude Code dynamic workflow. With the Python Agent SDK (0.2.90 or later), iterate the `query()` stream and look inside each `AssistantMessage` for a `ToolUseBlock` whose name is `"Workflow"`. The generated JavaScript orchestration script is in that block's input:

```python
async for msg in query(prompt=prompt, options=options):
    if isinstance(msg, AssistantMessage):
        for block in msg.content:
            if isinstance(block, ToolUseBlock) and block.name == "Workflow":
                script = block.input.get("script", "")
                print(len(script.splitlines()), "lines")
```

Make sure `options` includes `Workflow` in `allowed_tools` and that your prompt asks for a workflow in plain words.